Four things should be true of a local server before an organization approves it for employees' machines: its publisher can be identified, its source can be read, it carries provenance metadata, and it comes with an SBOM (software bill of materials). Servers that pass go on a brief list with their versions pinned, and both the list and the four criteria are published. This allowlist is how administrators define approved sources for local Model Context Protocol (MCP) servers, and using it should take less effort than going around it.